A Go developer who wants Claude for Desktop to look up weather alerts and forecasts can build a Model Context Protocol (MCP) server that queries the National Weather Service API. That is the project in the Go edition of MCP's "Build an MCP server" tutorial, whose two tools are named `get_forecast` and `get_alerts`. Claude for Desktop was picked as the host for simplicity, since MCP servers can connect to any client. Familiarity with the Go language and with LLMs such as Claude is the assumed background.